Zoom Docs is one of the places where Zoom AI Companion, Zoom's AI assistant, uses Anthropic's Claude. There Claude helps turn meeting content into actionable collaborative documents, wikis and plans. According to Anthropic's case study on Zoom, this streamlines post-meeting follow-ups and documentation, which are often time-consuming, and addresses the shortage of time between meetings for completing tasks.